# Common Misreadings of MCP's SEP-2149

SEP-2149, "MCP Group Governance and Charter Template", is a Process-type Specification Enhancement Proposal (SEP) for the Model Context Protocol (MCP). David Soria Parra and Sarah Novotny wrote it, David Soria Parra sponsored it, and its creation date is 2025-01-15.

**Misreading: "It is Final, so it states today's requirements."**
As a Final SEP it is preserved as a historical record of the accepted design and does not reflect changes made afterward. For authoritative requirements, consult the current MCP specification and its changelog.

**Misreading: "My Interest Group should be delivering code."**
Concrete deliverables, namely SEPs, reference implementations and code, are the output of Working Groups (WGs). An Interest Group (IG) supports discussion and knowledge-sharing on a topic in order to identify problems and gather requirements. Its outputs are problem statements, use cases and recommendations.

**Misreading: "Only Working Groups expect real effort."**
Both group types carry the expectation of active contribution.

**Misreading: "The proposal was only about paperwork."**
Several of its motivations concerned how groups reach decisions. Working groups hesitated and hit bottlenecks because it was unclear what they could settle on their own and what needed approval from Core Maintainers, one of the org-wide MCP contributor roles. Norms differed between groups, and one meeting could contradict another with no clear way to resolve the difference. Groups that got stuck had no escalation path, so disagreements dragged on or initiatives were abandoned.